Journal entries, reconciliations, and variance analysis all come up when a fund's finance team prepares the month-end close with Claude. For these three tasks, a team does not have to begin from nothing. In "The AI investment firm", its guide that covers back-office fund finance and treasury, Anthropic points to its finance plugin as a starting point for them.